**Q: Auditing our workload identity federation setup on the Claude API. How can I tell which service account a given rule points to?**

Look at the rule's `target` object. In the example response for List Federation Rules (`GET /v1/organizations/federation_rules`), it has `"type": "service_account"`, a `service_account_id` that begins with `svac_`, and a `service_account_name`:

```json
"target": {
  "service_account_id": "svac_01SDCCSbTxrXDpWc1phhtcfK",
  "type": "service_account",
  "service_account_name": "service_account_name"
}
```

The prefixes help keep IDs apart in an audit. The service account's ID starts with `svac_`, while the federation rule's own `id` starts with `fdrl_`.